**Revoking a service account does not end its Claude agent session**

An administrator removes Google Cloud access from a service account and expects the agent work it started to halt. The session carries on. The cause is timing: permission is verified when a session or deployment is created, not during its run. This is how Claude Managed Agents behaves on Claude Models on Google Cloud (Anthropic managed), the offering where Google Cloud handles access to the Claude API that Anthropic operates. It applies to whichever identity created the session, so the administrator has to stop the session directly.